**How an environment variable credential is substituted**

An environment variable credential stored in a Claude Managed Agents (beta) vault appears to sandbox code as a placeholder. Managed Agents replaces it with the real secret only in outgoing HTTPS requests to hosts that the credential allows. With the credential's `networking` set to `unrestricted`, that covers any host the environment lets the sandbox reach. The secret stays out of the model's direct reach unless a service sends it back, as an endpoint that echoes request headers does. Self-hosted sandboxes do not offer this credential type.